During a deadline week at a consultancy, a gateway container died and dozens of Claude Code replies stopped mid-sentence. Elena, the operator, is puzzled, because she left the cap on simultaneous requests at its default and assumed that this also capped memory.

In Claude apps gateway, it doesn't. Every open request holds memory in the gateway process, both while it streams and while it waits for a slot. At the default limit of 256 concurrent upstream requests, memory on an overloaded replica (one running copy of the gateway) still grows, because waiting requests keep their request bodies. A replica that runs out of memory is killed and drops every stream it holds.

Elena should size the container's memory for the number of requests open at peak, waiting ones included, and watch memory whenever she changes the limit.